**Where the title and the blocks go in a Zoom chatbot card**

To give a Zoom Team Chat chatbot message a title, and a subhead if one is wanted, a developer fills one part of the card's JSON, while the ordered content goes into a separate array of blocks. In the Chatbot API's message card structure, as the team-chat skill of the partner-built Zoom plugin for Claude describes it, both parts sit under `content`:

```text
content
  head   (title, optional subhead)
  body   (array of blocks)
```

Their full paths are `content.head` and `content.body`.